Reading from the longest prefix that had already been cached became automatic in the Claude API on January 15, 2025. From that date, setting a cache breakpoint was enough to trigger the behavior. Five days before, on January 10, 2025, Anthropic had worked on a related goal for asynchronous jobs, raising the cache hit rate in the Message Batches API. Both improvements belong to prompt caching, which stores prompt content so that it can be reused.